`forward_subagent_text` is a boolean on `ClaudeAgentOptions` that version 0.2.140 of the Claude Agent SDK for Python added. It forwards a subagent's text and thinking blocks as messages in the stream, which lets a consumer of the stream render the full nested transcript. The option matches `forwardSubagentText` in the TypeScript SDK.

```python
options = ClaudeAgentOptions(forward_subagent_text=True)
```